**Q: What engineers do I need to build Claude agents at a financial firm, and how many?**

Anthropic's financial services guide to building autonomous AI agents suggests a core technical team of four roles, sized in FTE (full-time equivalents):

- 1-2 AI/ML engineers with LLM experience, Python and some financial markets knowledge handle agent development, prompt optimization and testing.
- 1 AWS-certified cloud engineer with financial services cloud experience handles AWS infrastructure and security implementation.
- 1-2 integration developers who know capital markets systems, FIX protocol and REST APIs handle system connectors and API development.
- 1 platform engineer with experience in DevSecOps and financial services compliance handles deployment automation and monitoring setup.